The Long-Horizon Coding Agent Demo is an autonomous agent system published in the GitHub repository anthropics/riv2025-long-horizon-coding-agent-demo. It takes GitHub issues as its input and builds full-stack applications from them. Two components carry the work: AWS Bedrock AgentCore, which the repository's workflows invoke to run the agent, and the Claude Agent SDK. The repository is archived and no longer maintained.